Message Batches API jobs benefit from four habits. Check the batch's processing status regularly. Build retry logic for requests that fail. Consider dividing a very large dataset among several batches, which are easier to manage than one. Before submitting anything in bulk, dry run one request of the intended shape through the Messages API, Claude's synchronous endpoint, so that validation errors are avoided in the batch.